**Knowing when the skill is meant to apply**

A junior developer named Wen at a university help desk has just added the ServiceNow SDK plugin to Claude. She wonders what she has to say, or where she has to be working, for its ServiceNow guidance to be relevant to her request.

The plugin includes a skill named now-sdk, and the skill's description says when to use it. One trigger is a mention: the user refers to fluent, ServiceNow, or the now-sdk. Another is the setting: the user prompts for edits within a fluent application, which the description identifies by a `now.config.json` at the project root. A request such as "Help me change this ServiceNow application" meets the first condition because it names ServiceNow. If Wen asks for an edit inside a fluent application without using any of those words, the second condition covers her request.